**Q: So the `recording.completed` webhook is the only way to get hold of a Zoom transcript?**

No. The partner-built Zoom plugin in Anthropic's knowledge-work-plugins repository shows a REST API alternative in its Recording & Transcription guide. The app calls `GET https://api.zoom.us/v2/meetings/{meetingUuid}/recordings` with a Bearer token, finds the entry in `recording_files` whose `file_type` is `TRANSCRIPT`, and downloads it:

```javascript
const encodedUuid = encodeURIComponent(encodeURIComponent(meetingUuid));

const response = await axios.get(
  `https://api.zoom.us/v2/meetings/${encodedUuid}/recordings`,
  {
    headers: { 'Authorization': `Bearer ${accessToken}` }
  }
);

const transcriptFile = response.data.recording_files.find(
  f => f.file_type === 'TRANSCRIPT'
);
```

The example downloads the file from its `download_url` only if such an entry is found. It double-encodes the meeting UUID, which the guide calls for when the UUID contains `/` or `//`.